`contact_center_queue:read:admin` is the Zoom classic OAuth scope for viewing contact center queue information. In the Zoom plugin's classic scopes reference in anthropics/knowledge-work-plugins it covers listing and getting queues; listing queue agents, supervisors, templates, dispositions and disposition sets; getting a queue's operating hours; getting inbox access queues; and listing a queue's scheduled callbacks availability. It also covers listing and getting business hours, listing closures and getting a closure set, four APIs that appear under `contact_center_operating_hours:read:admin` as well.